# How a link's origin decides whether Claude asks in Cowork

A Cowork task that runs on your computer can read the web: Claude fetches a page and uses its contents. Some links are fetched right away, and every other link produces a prompt that asks for your permission first. The behavior below is that of the latest version of Claude Desktop. Earlier versions and tasks that run in the cloud can differ, not every account has the prompt, and these rules don't apply when an organization deploys Claude Desktop with its own model provider.

In **Manual** mode, the deciding question is how the link reached the task. These routes need no prompt:

- **Your message box.** Links that you typed or pasted and that are in the box when you send the message qualify, up to 100 per message.
- **Another device.** When you message the task from your phone or the web, every link in the text of that message qualifies.
- **A page already fetched.** Claude can follow that page's links, but only those to the same site as the address it fetched. If the address redirected to another site, none of the page's links qualify.
- **Claude's own web search.** Pages found this way qualify in some tasks, though not in all.
- **A scheduled task's prompt.** Links in the task's own instructions qualify.

Other routes lead to a prompt, even within a message that you send on the computer. Suppose the text of a connected document is part of your message, and a link appears only in that document. Claude asks before fetching it. The same holds for a link found only in a quote, a comment, or page data added to the message.